"How Metaview built self-improving prompts for application review" is a session from Code with Claude. It presents Metaview, a company whose work is aimed at recruiters. In Metaview's own description, "we help recruiters sift through thousands of resumes a day." The session title points to its subject: the prompts Metaview uses when reviewing job applications, and how the company made those prompts self-improving.